On her laptop, a data engineer has an MCP server defined in `claude_desktop_config.json`, and it starts without trouble because the command it runs is installed there. She opens an SSH session in Claude Desktop, which runs Claude Code on her team's cloud VM, and wants the same server available.

In an SSH session, most MCP servers from `claude_desktop_config.json` start on the remote machine, not on the laptop. She therefore installs the command that each server runs on the VM itself.

Before connecting she reads through the config. Desktop sends these servers' arguments and their `MCP_` environment variables to the remote machine, and one of her servers takes a database password as an argument. She keeps secrets out of those arguments and variables unless she trusts the VM with them.